**Browser automation in Claude Code: how the Chrome integration works**

Claude Code gains control of a web browser by integrating with Claude in Chrome, a browser extension distributed through the Chrome Web Store. The integration is available from two places: the Claude Code CLI and the Claude Code VS Code extension. Its typical uses are testing a web app, debugging with console logs, automating form filling, and extracting data from web pages.

Three properties describe how the integration behaves during a task.

First, Claude works in tabs that it opens for the job. A browser task begins with a new tab.

Second, those tabs share the login state of the browser. A site that the user is already signed into is accessible to Claude as well.

Third, the work is visible. Browser actions take place in real time in a Chrome window that the user can watch. Two kinds of page interrupt the automation: a login page and a CAPTCHA. On reaching either one, Claude pauses and asks the user to handle it manually.

Despite its name, the integration isn't limited to Google Chrome. Microsoft Edge works, and so do other Chromium-based browsers such as Brave, Arc, Vivaldi, and Opera. Whichever browser is chosen, the Claude in Chrome extension must be version 1.0.36 or later. The user also needs a direct Anthropic plan (Pro, Max, Ultra, Team, or Enterprise) and must be signed in to Claude Code with `/login`.